`CLAUDE_CODE_SKIP_FAST_MODE_NETWORK_ERRORS` and `CLAUDE_CODE_SKIP_FAST_MODE_ORG_CHECK` restore fast mode in Claude Code when its availability check fails, is intercepted, or is skipped for lack of an Anthropic credential. That check calls `api.anthropic.com` directly and doesn't follow `ANTHROPIC_BASE_URL` to an LLM gateway. An organization that uses fast mode includes one of the two variables, whichever matches its configuration, in these situations:

- Developers authenticate with `ANTHROPIC_AUTH_TOKEN` alone.
- Developers use a gateway-issued key in `ANTHROPIC_API_KEY` or from an `apiKeyHelper`.
- The network blocks or intercepts direct requests to `api.anthropic.com`.